# Decision guide: handling `credential_already_exists` in the Claude Tag API

In the Claude Tag API, a beta available only to Claude Enterprise organizations, errors from requests that change a Bundle's credentials mostly have status `400`. The exceptions are `create_outcome_unknown` with `503`, and `credential_host_in_use` and `credential_already_exists` with `409`. A Bundle holds credentials alongside instructions, repositories, plugins and domain entries.

The code `credential_already_exists` means that another credential in the Bundle has the same `allowed_hosts` and `path_prefixes`. The ID of that credential is in `error.details.credential_id`. Three questions settle what to do.

**Did you resend a request to add a credential?** Then the existing credential is usually the one that your first request added, and you don't need to do anything else.

**If not, whose credential is it?** Read it before changing it. It might hold someone else's secret, and you can't restore that secret.

**If yours should replace it, do the types match?**

| Comparison | Action | Note |
|---|---|---|
| Same type | Update the existing credential with your secret and settings, sending `null` for each unused optional field. | If you were updating another credential, you can delete that one. |
| Different type | Delete the existing credential and resend your request. | The deletion can't be undone, and the resent request can still fail with another error. |

When the refused request was an update, check your assumptions about the credential that you tried to change. It keeps its old hosts and paths, so it doesn't yet cover the ones that you sent.